Before shipping a "remove conversation" action in a film studio's internal tools, a developer must write the warning dialog and needs to know exactly what disappears.

The action maps to Delete chat in the Claude Compliance API, available to Claude Enterprise organizations with a Compliance Access Key that has `delete:compliance_user_data`. The dialog can state that the chat, its messages and any files attached to those messages are permanently deleted. The chat can't be restored, and it no longer shows up in list responses.

One more line is needed for chats in the unified Claude experience, where a chat can continue in a session in the cloud. Delete chat also deletes the cloud sessions that were started for that chat. It doesn't delete sessions that those sessions started in turn, so the dialog shouldn't promise that everything related is gone.